Some requests in a Claude Message Batch may keep running to completion after a developer asks to cancel the batch. The system is allowed to finish in-progress requests that cannot be interrupted before it finalizes the cancellation. Between the moment cancellation is initiated through the Cancel a Message Batch endpoint of the Message Batches API and the moment it is finalized, the batch is in a state named `canceling`.